**Q: If I never picked a storage location for my workspace on Claude Models on Google Cloud (Anthropic managed), which one did it get? Did I skip a screen?**

**A:** You skipped nothing. The setting you mean is workspace geo, which controls where data is stored at rest and where endpoint processing, like image transcoding, takes place. On Claude Models on Google Cloud (Anthropic managed) it isn't configurable: every workspace uses `"us"`, and the Claude Console doesn't display the **Workspace geo** field at all.

That `"us"` value doesn't determine where model inference runs. Workspaces on this platform allow all inference geos and default to `"global"`, with both settings read-only in the Console. To get US-only inference there, set `inference_geo: "us"` on each request to a Claude 4.6 or later model.